Priya runs operations for a small online shop. She has an agent that can summarize orders, but someone still has to start it by hand, choose where it runs and type the first instruction. She wants all of that described once in code, so that the agent can run on its own.

The Anthropic Terraform provider, which is in public beta and manages Claude Managed Agents resources as code, has the `anthropic_beta_deployment` resource for this job. A deployment is a configured instance of an agent. It binds the agent to everything needed to run it autonomously: an environment, credentials, initial events and an optional schedule.

In Priya's configuration, `agent` names the agent, `environment_id` names the environment and `initial_events` holds the opening instruction. `vault_ids` supplies stored credentials, and `schedule` makes the deployment fire automatically if she sets it.